**Looking for an enum constant for the code execution caller**

I assumed `AllowedCallers` in the Anthropic Go SDK takes typed constants, the way skill types do. What goes in there?

**Answer:** Plain strings. `ToolParam.AllowedCallers`, the field that sets up programmatic tool calling on the Claude API, is a `[]string`, for example `[]string{"code_execution_20260120"}`. The string only names the caller, so the code execution tool itself must also appear in the request's `Tools`, declared as `CodeExecutionTool20260120Param`. No beta header is involved.

```go
Tools: []anthropic.ToolUnionParam{
    {OfCodeExecutionTool20260120: &anthropic.CodeExecutionTool20260120Param{}},
    {OfTool: &anthropic.ToolParam{
        Name:           "get_invoice",
        InputSchema:    anthropic.ToolInputSchemaParam{Properties: map[string]any{"invoice_id": map[string]any{"type": "string"}}, Required: []string{"invoice_id"}},
        AllowedCallers: []string{"code_execution_20260120"},
    }},
},
```